CI/CD in the anthropics/claude-cookbooks repository, meaning its automated GitHub Actions workflows, treats maintainers and outside contributors differently. Testing of notebook execution is for maintainers. For everyone else, the Claude Cookbooks contributing guide states: "External contributors will have limited API testing to conserve resources." Conserving resources is the only reason the guide gives for the limit.